Two lawyers compare notes: one is asked which matter a handbook edit belongs to, while the other, who works in-house, has never seen the question. The difference comes from a setting that the handbook-updates skill in Anthropic's employment-legal plugin checks, `## Matter workspaces` in the practice-level CLAUDE.md. If `Enabled` is `✗`, the default for in-house users, the skill uses practice-level context and the matter machinery is invisible. If workspaces are enabled and no matter is active, the skill tells Claude to ask: "Which matter is this for? Run `/employment-legal:matter-workspace switch <slug>` or say `practice-level`." The first lawyer can therefore either run that command with the matter's slug or reply `practice-level`.